**We haven't agreed on group names and finance hasn't told us who owns billing. Does our Claude Enterprise group setup have to wait?**

No, neither one blocks group setup. A naming convention for the Claude groups you'll create can be worked out in parallel. It's easy to agree on before any groups exist, and renaming later just needs a resync.

The billing owner is needed for the contract and for the spend decisions, so identifying that person can wait until you reach the spend decisions. Put your attention on the four must-dos: at least two Owners as lockout insurance, the identity provider connection with single sign-on enforced, the provisioning app, and a verified domain with claiming on.